A user who wants Claude to work with files and run terminal commands on their own computer, rather than only in a chat, can add an extension from the Claude marketplace for that purpose. The extension is Desktop Commander. Its listing describes the goal as building, exploring and automating on the local machine, with requests phrased in natural language and carried out through file access and terminal access.